Someone who runs Claude Code from an account on the Claude Max plan may wonder which of Anthropic's privacy guidance applies to that use. The account's plan settles it: when accounts from Claude Free, Pro or Max use Claude Code, the Anthropic Privacy Center's guidance for consumer products is the one to read. Those three plans are themselves what the Privacy Center calls consumer products.